**Why hours-long Claude Code tasks need a different approach**

A refactor that touches a dozen files, or a new feature built from the ground up, can occupy Claude Code for hours, and every extra correction along the way drags the job out further. Prompting once and checking the result, as with a small task, doesn't cover work of that size. Handling it comes down to a pair of habits: scope the work before Claude begins, then steer Claude as it executes.